Two friends in advertising compare notes over lunch. One sells ad space for a recipe website, the other buys media for a shoe brand, and both have connected their PubMatic accounts to Claude. Their lists of tools don't match, and the buyer wonders whether his setup is broken.

A difference like this is expected with the PubMatic MCP connector for Claude. The available tools depend on the user's PubMatic account type, which may be Publisher, Buyer or Activate Advertiser, or Demand Partner. The connector shows only the tools that the authenticated account is entitled to. Creating sites and ad tags, for example, is a Publisher capability, while campaign and media-buy management is for Buyer or Activate Advertiser accounts. When a tool is absent, the account type used to connect is the thing to check.